**An editor reads each Claude Sonnet 5.5 draft before replying, always more than five minutes, rarely a full hour. Ping the prompt cache or pay for the longer lifetime?**

Pay for the 1-hour duration. For Claude Sonnet 5.5 and Claude Opus 5.5, that is the recommendation whenever a pause over 5 minutes precedes every turn and few pauses pass an hour.

Keep-alive requests, the extra calls that refresh the 5-minute cache, go out every 4 minutes, so longer waits need more of them. In Anthropic's measurements on both models, keep-alive cost a few percent more than the 1-hour duration when pauses were 6 minutes, and over 50% more when they were 45 minutes.